Dana manages key accounts and wants help recording calls, but she dislikes the thought of entries landing in Salesforce unseen, and her calendar mixes customer calls with team stand-ups. Claude in Chrome (all paid plans) handles both concerns when the prompt spells out the steps and ends with a review instruction. After logging into Google Calendar and Salesforce in Chrome, she can send this:

```
Log my calls from today in Salesforce.

Steps:

  1. Go to my Google Calendar and find today's external meetings (skip internal)
  2. For each meeting, look up the attendees in Salesforce
  3. Create an activity log for each call—I'll provide a quick summary of what was discussed
  4. Format each log with next steps included

Do not submit. Show me everything for review before saving to Salesforce.
```

Step 1 leaves out the stand-ups. The last line tells Claude to show her the drafts before anything is saved.